**`inline-tools-2026-09-15` on four platforms**

`inline-tools-2026-09-15` is a beta header that applications can send on the Claude API, Claude Platform on AWS, Claude Models on Google Cloud (Anthropic managed) and Microsoft Foundry to add and remove tools mid-conversation. It needs a supported model, such as Claude Opus 5.6; Claude Sonnet 5 is excluded. Under this header, the `tool` field of a `tool_addition` block can point to a declared tool with a `tool_reference` or carry the definition in full:

```python
{"type": "tool_addition",
 "tool": {"type": "tool_definition", "definition": {...}}}
```

During the beta, the computer use and browser use tools must be declared in `tools` and added by reference.